**How can I wipe what Claude stored for one Slack channel without pulling it out of the whole workspace?**

Remove that channel's scope. In Claude Tag, a scope is a channel, a workspace, or your whole organization, and each has a page under **Claude's access > Channels**. Open the channel's page, and if its **⋯** menu lists **Remove this scope**, choose it. That deletes the channel's sessions, memory, routines, and published artifacts while Claude stays in the workspace, so uninstalling the app is unnecessary.

Claude can keep answering in the channel afterward, with access inherited from its workspace. That happens when the workspace's own setting is on, or when it has none and the **Slack** page's setting is on. To prevent it, run `/remove @Claude` in the channel first.